**When stopped refreshes break every Linked billing customer**

Clearing your app's default workspace or switching off **Offline access** halts token refreshes. In one Linked billing configuration, requests for all customers then begin failing as each access token runs out. In the same configuration, a lost refresh token leaves its customer unbillable until that customer links again. The Claude Platform OAuth beta behaves this way when operator-only authentication, the default that allows billing through the operator service account alone, has been turned off.